Dreaming, the Claude Managed Agents feature that reviews an agent's past sessions alongside its memory store, surfaces patterns that a single session can't see. Anthropic's changelog entry of May 6, 2026, which announced the research preview, gives two examples of such patterns: recurring mistakes, and preferences shared across a team.